**A narrow topic with free-form questions**

Consider a tool devoted to legal research where customers phrase questions however they like and read Claude's replies exactly as Claude wrote them. Its subject is narrow, yet the customers still direct Claude freely and see its unaltered text. Claude Platform classifies such a tool as a promptable offering, and the same goes for an assistant confined to any other single field under those conditions.